An accounting software vendor's engineer is about to restart the service that links Claude to an internal invoice system. He has two files from the latest installer run and assumes, without proof, that they belong together.

Claude Enterprise MCP tunnels call for that proof before a new certificate goes live. When setup has added a certificate authority (CA) because the stored one was lost, the first action is to verify that the stored CA signed the stored server certificate. With OpenSSL 3 on the first Docker Compose host, the check is:

```bash
sudo openssl verify -no-CApath -no-CAstore -CAfile data/ca.crt data/tls.crt
```

On Helm, the same `openssl verify` options run against `ca.crt` and `tls.crt` taken from the `mcp-tunnel` Secret.

`OK` in the output is the only signal to go on with the switch. With any other result, he does not continue and revokes nothing.